**Executing the query without the explanation**

A chain-of-thought response from Claude contains both step-by-step reasoning and a SQL query, and only the query belongs in the database call. The reasoning can be pulled into its own variable and printed, while the text between `<sql>` and `</sql>` is what gets run. The Python code in the Claude Cookbook's "Text to SQL with Claude" guide, dated September 23, 2024, gets the response from its helper `generate_sql`, separates the two parts with chained `split` calls on the XML tags, and executes the query with its helper `run_sql(sql)`.

```python
result = generate_sql(prompt)
thought_process = result.split("<thought_process>")[1].split("</thought_process>")[0].strip()
sql = result.split("<sql>")[1].split("</sql>")[0].strip()
print(thought_process)
display(run_sql(sql))
```